**Getting the next message and counting tokens**

To have a model continue a conversation through the Claude API, a client sends a structured list of input messages, which can contain text and/or images. The beta reference assigns that job to `POST /v1/messages` (Create a Message), where the model writes the conversation's next message. Finding out how many tokens a Message contains is a separate operation with its own path, `POST /v1/messages/count_tokens` (Count tokens in a Message).